**Q: Which of my own commands in Claude Code can knock out a running `/steward` watch without me meaning to?**

A watch is Claude's continuing work on your pull request, begun after `/ship`'s review or by `/steward`. Several everyday commands can end it, and the `Stopped watching` line tells you which one did:

- `/clear`, `/resume`, or `/branch` can put you in a different session, giving `you moved to another session`.
- Starting a `/loop` gives `another loop took its place`. Before v2.1.331, the wording was `its check-ins were replaced`.
- Typing `/ship` or `/steward` a second time gives `your new command took over this session`.